`text` is the default content type for MCP (Model Context Protocol) tool results, according to the tool-design reference of the `build-mcp-server` skill in the `mcp-server-dev` plugin of anthropics/claude-plugins-official. It is one of five types that the reference lists to show that tools can return more than strings. The other four are `image`, `audio`, `resource_link` and embedded `resource`. A `text` item has this shape:

```
{ type: "text", text: string }
```